An insurance software developer has inherited a module that rewrites the agent's plan from a long rule catalog, and she is unsure where all that logic goes if the team moves to one agent. Anthropic's guidance on the single agent loop, published October 22, 2026, sorts it out. The plan-rewriting code step is no longer needed, since the model decides each step. Ordering and domain procedure become skills, which are team procedures the agent loads when needed. Hard limits such as validation and approval gates move into tools, along with anything that arises mid-conversation, like memory lookup. Code keeps two jobs in Anthropic's design. It can load anything cheap and almost always relevant, such as an entity resolution step. It can also handle mechanical work inside tools the loop calls, including payload construction, stream parsing, and resuming a clarification.